**Q: My "agent is busy" spinner lights up for internal housekeeping work that users don't care about. Can I filter those tasks out in the Claude Agent SDK for TypeScript?**

Filter on the `ambient` flag. Version 0.3.247 of the Claude Agent SDK for TypeScript added it so that hosts can exclude housekeeping tasks from activity indicators like your spinner. The flag can appear in three places: `task_started`, `task_notification`, and the task entries of `background_tasks_changed`. If your indicator draws on more than one of those, apply the same check to each. `ambient` is optional, so many entries may not carry it, and your code should exclude only the tasks that are flagged.